A logistics startup runs its dispatch assistant on Amazon Bedrock and fails over to Google Cloud. When a request is refused on Bedrock, the code appends the partial answer and retries on the other cloud, and the credit is rejected.

Fallback credit, a Claude Platform beta that returns a token on a refusal to spare the retry a second caching charge, is stricter on these platforms. On Amazon Bedrock and Claude Models on Google Cloud (Google managed), there are no workspaces, so the token is bound to the caller identity. It redeems only with the unchanged request, with no partial answer added, and only on the platform that issued it. The startup should resend the original request on Bedrock under the same identity, changing the model.

Microsoft Foundry differs: its token is bound to the organization and workspace, as on the Claude API.